**Found `inference_geo` in one of our Claude API request builders and `speed` in another. Relevant to a cost audit or ignorable?**

Both are relevant. `speed` and `inference_geo` are price modifiers: request parameters billed at a premium over the standard rate. Token counts alone do not show them, so an estimate built from tokens and standard prices misses the premium on those requests.

Search the request-building code for every place that sets either one, and check for any other parameter that carries a premium as well, since these two are examples of the category. Take the rates from Anthropic's current pricing page, and record in the cost profile which call paths use a modifier.